**freee plugin: the trust warning on its listing**

The freee plugin's page in the Claude marketplace ends with a warning placed after its list of tools: "Only use plugins from developers you trust. Anthropic does not control which tools developers make available and cannot verify that they will work as intended or that they won’t change." The notice applies to a plugin that connects freee's products to Claude for drafting, registering and analyzing data.